Priya leads design at a small app studio and wants Claude to turn her mockups into notes that developers can build from. She is writing a skill, a folder whose `SKILL.md` file holds instructions for Claude, and she is stuck on the `description` field, which Claude uses to decide whether to load the skill.

Chapter 3, "Planning and design," of Anthropic's "The Complete Guide to Building Skills for Claude" offers a sample that it labels "specific and actionable":

```yaml
description: Analyzes Figma design files and generates developer handoff documentation. Use when user uploads .fig files, asks for "design specs", "component documentation", or "design-to-code handoff".
```

Three things are present in those two sentences. The first sentence says what the skill does. The second names the relevant file type, `.fig`, and lists phrases a user might say. Priya can follow the same pattern with her team's own wording.